When a safety check by Anthropic ends a turn in Claude Managed Agents (beta) with async tools, the thread's scripts do not keep running. The server ends them and closes their calls, even calls that were waiting on you. This differs from most stops, after which scripts stay open, because this error is not counted as a stop. The event that reports the ended turn is `session.error`.